A plant systems engineer is reviewing what Claude does at the start of a sourcing request. She wants to know how it locates her plant's saved details before it drafts anything for suppliers.

The `supplier-quote-request` skill in the Claude for Manufacturing plugin tells Claude to find the plant setup first. It runs this command, where the bracketed part stands for the skill's own folder:

```
python3 -I <this skill's folder>/../../shared/scripts/plant_setup.py find
```

The command is run from the task's own folder, and Claude is told never to `cd` into the plugin. After that, the order is:

1. Do the script's `setup_page_first` step.
2. Read the profile at `profile_path`.
3. Read any rate at `rates_path`.

The skill points to `../../shared/replies.md` for how this is to be done.